**Recipe: pulling RSVP details out of a message with Pydantic and Claude**

*Goal.* Turn a free-text reply to an event invitation into a Python object. This is data extraction, a core use of structured outputs on the Claude API, the capability that makes responses follow a schema. Extraction works from text or images. The same approach sorts content into categories, generates structured reports and formats API responses.

*Idea.* You describe the fields you want, and Claude answers with JSON containing them. No handwritten JSON schema is needed, because a type in your own language can describe the structure. In the Anthropic Python SDK, that type is a Pydantic model.

```python
from pydantic import BaseModel
# ...


class Rsvp(BaseModel):
    name: str
    email: str
    attending: bool


client = Anthropic()

response = client.messages.parse(
    model="claude-opus-5-6",
    max_tokens=1024,
    messages=[
        {
            "role": "user",
            "content": "Extract the RSVP: Priya Nair (priya@example.com) will be there on Friday.",
        }
    ],
    output_format=Rsvp,
)

print(response.parsed_output)
```

*Steps.*

1. Subclass `BaseModel` with one attribute per field.
2. Call `client.messages.parse()`, the recommended method, and pass the class as `output_format`.
3. Read the `Rsvp` object from `response.parsed_output`.

*What the SDK does for you.* It transforms the schema of `Rsvp`, places it in the API field `output_config.format`, validates what Claude returns and parses it into your class. The Python argument and the API field have different names: you write `output_format`, and the request carries `output_config.format`.